# Worked example: a wrapper script that authorizes on token claims

Suppose a wrapper script in a Claude Code self-hosted environment (public beta on Team and Enterprise plans) should continue only for a session token from its own environment, and should record who created the session. Wrappers execute inside the session before Claude starts, so the runner's built-in decoder is available and no JWT library is needed.

```bash
claims=$("$CLAUDE_RUNNER_CLAUDE_BIN" self-hosted-runner decode-token) || exit 1

echo "$claims" | jq -e '.iss == "ccr"
  and .["ccr:role"] == "session_worker"
  and any(.aud[]; . == "ccpool_...")' > /dev/null || exit 1

creator=$(echo "$claims" | jq -re '.act.email // .act.sub') || exit 1
```

**First command.** `CLAUDE_RUNNER_CLAUDE_BIN` holds the absolute path of the runner's own binary. Calling it instead of a PATH-resolved `claude` keeps the decode on the binary the runner uses. The subcommand removes the token's prefix, validates the signature against the JWKS endpoint, checks expiry, and emits the claims as JSON.

**Second command.** Signature and expiry are all that `decode-token` checks. Since this wrapper's decision rests on `iss`, `aud`, and `ccr:role`, it compares them explicitly. Replace `ccpool_...` with your environment ID.

**Third command.** The filter prefers the email address and falls back to `act.sub`. The `-e` in `jq -re` turns a missing claim into a non-zero exit. Without it, `jq -r` would print `null`, exit zero, and hand that string to whatever consumes `creator`.

**Possible results.** A user-created session yields an email when one was recorded, or `user:<id>` otherwise. A session created by your organization's service identity yields `agent:<id>`, because its token has an `agent:` subject and omits `act.email`, `ccr:account_id`, `account_email`, and `account_uuid`.